**Q: I've got retrieval working, but I'm stuck on the wording. What do I tell Claude so it answers from my docs and skips the "Here is the answer" opener?**

The Level 2 (summary indexing) answer prompt in the Claude Cookbook retrieval augmented generation (RAG) guide, published July 2, 2024, is a good model. This Python prompt, sent to `claude-haiku-5-5`, puts the question in `<query>` tags and the retrieved context in `<documents>` tags. It tells Claude to stay faithful to the context, to deviate only if 100% sure it already knows the answer, and to avoid preamble.

```python
prompt = f"""
You have been tasked with helping us to answer the following query:
<query>
{query}
</query>
You have access to the following documents which are meant to provide context as you answer the query:
<documents>
{context}
</documents>
Please remain faithful to the underlying context, and only deviate from it if you are 100% sure that you know the answer already.
Answer the question now, and avoid providing preamble such as 'Here is the answer', etc
"""
```